Priya, a product designer at a meal-kit company, has just finished a round of customer interviews. She has a pile of raw transcripts, a readout coming up, and a habit of pasting lines into a spreadsheet until patterns appear.

Claude Cowork fits this job. Claude Academy has a use case for it, "Synthesize user interviews into findings", which is filed under Design and takes about 10 minutes. It turns raw interview transcripts into a research findings doc with themed findings and supporting quotes.

Priya drags the transcripts, her discussion guide and the participant roster into one folder on her machine, then gives Claude access to that folder in the Claude desktop app. Her prompt asks for 5-7 plainly named themes, 2-3 verbatim quotes per theme attributed to participant ID, and the team's open questions. Claude writes the findings doc back to the same folder.